**Q: Our practice sues in some cases and defends in others. How does the litigation-legal chronology skill know whose perspective to use when it rates events?**

The skill, from Anthropic's claude-for-legal repository, reads `## Side` in your practice profile, plus the per-matter posture if a matter overrides that default. When the side is both or varies, it has Claude ask you, for each chronology, which framing to apply to the 🔴/🟡/⚪ significance tags. The underlying timeline is side-neutral, and only the significance read changes. The chosen framing is noted at the top of the output:

```
Significance tags applied from [plaintiff / defense] perspective.
```

A Statement of Facts variant uses the side default unless you specify otherwise.